`/auto-mode-setup` in Claude Code, which drafts the environment entries that tell the auto mode classifier what to trust, asks questions before it scans anything. It asks how you use the project and offers two optional scans, each adding one source to the ones it always reads. One optional scan reads the first word of each command in your shell history. The other reads the remote hosts and names of the repositories under your home directory.